If an agent looks things up on the web during a session, each lookup adds a fee beyond tokens and runtime. That fee works out to $10 USD for 1,000 searches, so 50 of them cost $0.50 USD. It is not a special agent rate but the standard web search charge of the Claude API, and Claude Managed Agents applies it to any web search triggered inside a session. Sessions on Amazon Bedrock are billed by AWS, so Anthropic's Managed Agents rates don't hold for them.